Determining the details to extract is a preparation step for legal summarization with Claude. It consists of identifying the specific information that each summary should contain before the workflow is built. The step exists because no document has a single correct summary, and Claude can find it difficult to decide which details belong unless it is given clear direction. Specifying them is the route to optimal results.